`host/owner/repo` and `host/owner/*` are the Claude Tag Bundle repository entry forms for a GitHub Enterprise host. The first names one repository, and the second names every repository that the GitHub App reaches in the GitHub organization `owner`. The `host` part is never `github.com`. Only the write access list takes these forms in the Claude Tag API, which is in beta for Claude Enterprise organizations only.